**Doesn't a BAA with Anthropic extend to Enterprise Frontier Safeguards?**

It doesn't. Enterprise Frontier Safeguards (EFS), in beta on Claude Platform, is not a HIPAA-eligible service and isn't covered under a Business Associate Agreement (BAA). A workspace that handles protected health information (PHI) must not be moved to EFS, and PHI must not be sent to a workspace that uses it.

Certain organizations that already have EFS access get an extra step. If the organization has both a Legacy Zero Data Retention (ZDR) arrangement and a BAA with Anthropic, the Claude Console displays a required checkbox about PHI. It appears each time EFS is turned on for a workspace, so expect it again on the next one.